**How a Zoom chatbot gets its scopes**

Three scopes give a Zoom chatbot its basic bot functionality and the ability to list channels and members, and the developer does not have to add them by hand. Bot functionality comes from `imchat:bot`, channel listing from `team_chat:read:list_user_channels:admin`, and member listing from `team_chat:read:list_members:admin`. According to the Zoom plugin's team-chat environment setup guide in anthropics/knowledge-work-plugins, these Chatbot API scopes appear automatically once the developer enables Team Chat Subscription on the app.